**Q: We're cleaning up prompts for Claude Fable 5.2, mostly deleting stale rules our agents carry around. Deletions are harmless to sessions already in progress, right?**

Removals need the same care as additions. When adapting prompts for Claude Fable 5.2, apply all of these edits in new conversations only: adding system prompt text, changing a tool description, and removing lines from the system prompt or from the notes and rules your agents carry.

The reason is the prefix check. A stored conversation resumed after a change to `system`, `tools`, or an earlier message can fail that check, and the request then gets a 400 error. If an ongoing session needs different instructions, put them in the newest turn, or append a system message where mid-conversation system messages are available.